**Asking the Claude API why a request missed the prompt cache**

A developer whose Claude API request misses the prompt cache needs to know what differs between that prompt and the one from the turn before. Anthropic released a way to ask, saying that with it "a cache miss is no longer a guess." The API points to the place where the new prompt departed from the previous turn. This capability, called cache diagnostics, was announced in public beta on May 13, 2026.